Three tool names, `redact`, `reinstate` and `self_check`, make up the full tool list of one plugin on the Claude marketplace. That plugin swaps patient identifiers and personal data in text for labelled tokens and can bring the original values back afterwards. The tools belong to Redacta, listed at claude.com/marketplace/plugins/redacta.